**Lab exercise: take one PDF through its whole life in the Claude Files API (Python SDK)**

In this exercise you upload a PDF, have `claude-opus-5-6` summarize it with citations turned on, inspect the stored file and remove it.

**Step 1: upload and keep the ID.** The `id` field of the upload response is the value that later calls take as `file_id`.

```python
client = anthropic.Anthropic()
uploaded = client.files.upload(
    file=("document.pdf", open("/path/to/document.pdf", "rb"), "application/pdf"),
)
file_id = uploaded.id
```

**Step 2: request the summary.** The message holds a `text` block with the instruction and a `document` block that points to the file.

```python
response = client.messages.create(
    model="claude-opus-5-6",
    max_tokens=1024,
    messages=[{"role": "user", "content": [
        {"type": "text", "text": "Please summarize this document for me."},
        {
            "type": "document",
            "source": {"type": "file", "file_id": file_id},
            "title": "Document Title",
            "context": "Context about the document",
            "citations": {"enabled": True},
        },
    ]}],
)
print(response)
```

Only `type` and `source` are essential in the `document` block. The `title` and `context` strings are optional, and so is `citations`, which enables citations for a PDF or text file. All three are siblings of `source`, not members of it.

**Step 3: inspect.** Fetch information about this one file, then list your uploads.

```python
print(client.files.retrieve_metadata(file_id))
print(client.files.list())
```

The list call yields the first page only. Later pages are reached with a cursor: a response's `next_page` value becomes the next request's `page` parameter. The SDK's auto-pagination helpers can do that work for you.

**Step 4: delete.** This call removes the file from your workspace, and the file cannot be recovered afterward.

```python
client.files.delete(file_id)
```